**Our finance lead needs to get into billing for Claude. Do I have to make her an Owner? That feels like too much.**

You don't. Claude Enterprise plans let a custom role carry admin permissions, which open specific administrative areas, such as billing or privacy, to a member who isn't an Owner. In Organization settings > Roles, open the role and go to the Permissions tab of the role editor. Each admin setting takes one of three levels: No access hides the area, Can view is read-only, and Can manage gives full read and write access. Assign the role to a group she belongs to. Her own role must be set to "Custom," because admin permissions from custom roles don't apply to members with the User, Admin, Owner, or Primary Owner role.